Thinking blocks, raw file bytes, token usage, cost, and latency are all excluded from session transcripts in Anthropic's Compliance API. The exclusion is the same for local sessions, which run on users' machines, and for remote sessions, which run in the cloud. Two of the five items have another home: the Claude Enterprise Analytics API makes token usage and cost available.